From a field office with a sluggish link, Amara sends Claude Code telemetry to a collector on another continent. She wants to give the export more time, both for sending queued trace data and for wrapping up when a session exits.

Claude Code has a separate environment variable for each, both in milliseconds. `CLAUDE_CODE_OTEL_FLUSH_TIMEOUT_MS` is the timeout for flushing pending OpenTelemetry spans, the trace records still waiting to be sent, and defaults to 5000. `CLAUDE_CODE_OTEL_SHUTDOWN_TIMEOUT_MS` is the timeout for the OpenTelemetry exporter to finish on shutdown, and defaults to 2000.

She raises both in `~/.claude/settings.json`:

```json
{
  "env": {
    "CLAUDE_CODE_OTEL_FLUSH_TIMEOUT_MS": "15000",
    "CLAUDE_CODE_OTEL_SHUTDOWN_TIMEOUT_MS": "10000"
  }
}
```

A session that is already running keeps its startup OpenTelemetry values, so Amara relaunches `claude` for the new timeouts to apply.